**The IRC's Burkina Faso team and the February 2026 pneumonia spike**

The International Rescue Committee's (IRC) team in Burkina Faso caught a spike in respiratory infections in February 2026, with more than 25,000 pneumonia cases in a single month. According to Anthropic's customer story on the IRC, the finding came from multi-month trend analysis in the offline health dashboard that the IRC built with Claude Enterprise. The team traced the spike to unusually warm, dusty harmattan winds that arrived ahead of the usual seasonal peaks.